**Two wrong-shell errors when installing Claude Code on Windows**

`The token '&&' is not a valid statement separator` appears when the shell is PowerShell. The fix is the PowerShell install command for Claude Code:

```powershell
irm https://claude.ai/install.ps1 | iex
```

`'irm' is not recognized as an internal or external command` appears when the shell is CMD. The fix is the CMD install command:

```batch
curl -fsSL https://claude.ai/install.cmd -o install.cmd && install.cmd && del install.cmd
```

In both cases the native install command didn't match the open shell.